**Planning meeting in an hour, and I can't reach Anthropic's page with measured savings for caching, batching and so on. Should I just put in the percentages I recall?**

Leave the percentages out. When the current measured figures for Claude API cost levers, published on Anthropic's Cost Optimization page, are unavailable, size each expected saving in relative buckets with no numbers, for example larger versus smaller, and state that the page could not be fetched. The per-model figures change with each model release, so recalled ones are not a source. If nothing current is available and someone still insists on a number, it can appear only with the label "unverified - from memory", repeated at every place the number shows up.